**`anthropic-version` and `anthropic-beta` in List Agent Versions (Amazon Bedrock)**

`anthropic-version` and `anthropic-beta` are the two optional headers of List Agent Versions (`GET /anthropic/v1/agents/{agent_id}/versions`), a beta Managed Agents endpoint of the Claude API on Amazon Bedrock. `anthropic-version` takes a string, and `anthropic-beta` takes an array of AnthropicBeta values. An example curl request for this endpoint sets them with these flags:

```bash
-H 'anthropic-version: 2026-10-21' \
-H 'anthropic-beta: managed-agents-2026-04-01'
```